**Should the old key be deleted?**

Hearing that a new signer starts in February 2027, a developer at a yoga-studio booking service drafts a change that removes the existing key from their hand-written verifier.

That change would be a mistake. In the beta Access Transparency transparency log, the ML-DSA-65 key joins the ECDSA key and does not replace it. Checkpoints, the signed commitments to the log's entries, carry two signatures when served from February 5, 2027: one ECDSA and one ML-DSA-65. Earlier checkpoints have only the ECDSA signature.

The work depends on the tool. Teams that run the `axt-verify` verifier have nothing to do, because it checks signatures from the keys built into their release. A self-maintained verifier, like this one, must accept a checkpoint with more than one signature line, and that fix belongs in place before February 5, 2027.